**What triggers a memory sync in a self-hosted sandbox**

*I expected a background job firing every 15 seconds, but the syncs from my Claude Managed Agents worker look irregular. Is the timer broken?*

No timer exists. The self-hosted worker (beta) checks the sync interval, 15 seconds by default, after each call to a tool that runs in your sandbox, such as `bash`, `read`, or a custom tool. The call counts even when it has nothing to do with memory.

If the interval has passed since the last sync, the worker syncs in both directions: it writes changed memories from the memory store to disk, and it uploads files that the agent changed. The 15 seconds is therefore the shortest gap between syncs, and the actual spacing follows the agent's tool calls.